**Compliance API returns 403. Can the response tell me which permission my key lacks?**

Yes. When a Compliance API call goes beyond the key's scopes, the 403 `permission_error` carries a message shaped as `Missing required scopes. Got: [<scopes the key carries>] Needed one of: [<scopes the endpoint accepts>]`:

```json
{
  "error": {
    "type": "permission_error",
    "message": "Missing required scopes. Got: ['read:compliance_activities'] Needed one of: ['read:compliance_user_data', 'read:org_audit']"
  }
}
```

The `Got` list shows what your key holds, which makes it a handy way to inspect an unfamiliar key. In this example the key carries only `read:compliance_activities`, and the endpoint would accept either `read:compliance_user_data` or `read:org_audit`. If you parse the message, handle the delete endpoints too: they write `Needed: [...]` in place of `Needed one of: [...]`.